Mei runs a nightly TypeScript job in which Claude reviews pull request code. Nobody is awake to answer prompts, and the agent should look at files without changing them.

To lock down a Claude Agent SDK agent, pair `allowedTools` with the `dontAsk` permission mode, which never prompts:

```typescript
const options = {
  allowedTools: ["Read", "Glob", "Grep"],
  permissionMode: "dontAsk" as const
};
```

Calls to `Read`, `Glob`, and `Grep` are approved, except for actions that no mode auto-approves and reads from network paths. Every other call that would have prompted is denied instead. If Mei has installed a mod, it can still approve some of those calls. Calls that need no approval in `default` mode, such as read-only Bash commands, also run whether or not she lists them.